**Source of truth for memory in `self_hosted` environments**

The source of truth for a Claude Managed Agents memory store is the store on Anthropic's side, including when the session runs in a `self_hosted` environment. The files under `/mnt/memory/` in your sandbox are a working copy that `EnvironmentWorker` (Python, TypeScript or Go SDK) downloads and syncs. Memory versions, redaction, and viewing or editing in the Console therefore behave the same as for cloud sessions. Self-hosted memory stores are unavailable on Claude Platform on AWS and Claude Models on Google Cloud (Anthropic managed).